# Memory stores in the Claude API: what they are and how one is created

A memory store is a named container for agent memories in the Claude API. Every store is scoped to a workspace. A store reaches an agent through a Managed Agents session: when the store is attached in the session's `resources[]`, it is mounted as a directory that the agent can both read and write.

Stores are created with `POST /v1/memory_stores`. The endpoint is in beta, so each request must carry one of two values in the `anthropic-beta` header: `agent-memory-2026-07-22` or `managed-agents-2026-04-01`. Two other headers, `anthropic-version` and `anthropic-workspace-id`, are optional strings. In the body only `name` is required, while `description` and `metadata` may be omitted. A minimal request looks like this:

```bash
curl https://api.anthropic.com/v1/memory_stores \
    -H 'Content-Type: application/json' \
    -H 'anthropic-version: 2026-10-21' \
    -H 'anthropic-beta: agent-memory-2026-07-22' \
    -H "Authorization: Bearer $ANTHROPIC_API_KEY" \
    -d '{
          "name": "x"
        }'
```

A successful call returns a `BetaManagedAgentsMemoryStore` object with eight fields:

| Field | Content |
|---|---|
| `type` | The value `"memory_store"` |
| `id` | The unique ID, in the form `memstore_...` |
| `name` | The human-readable name |
| `description` | Free text about the contents |
| `metadata` | String key-value pairs |
| `created_at` | Creation time |
| `updated_at` | Time of the last change to the store |
| `archived_at` | Archive time, or `null` |

The three timestamps are written in RFC 3339. Keep the `id` after creation, because it is the value used to attach the store to a session.